`service_tier` and `speed` are two fields of the `BetaUsage` object in the Claude beta Messages API that describe how a request was handled.

```
service_tier: "standard" or "priority" or "batch" or null
speed: "standard" or "fast" or null
```

The `service_tier` field says whether the request used the standard, priority or batch tier. The `speed` field gives the inference speed mode used for the request, either standard or fast. Each field can also be null.